**`CLAUDE_CODE_SIMPLE_SYSTEM_PROMPT` and output styles**

`CLAUDE_CODE_SIMPLE_SYSTEM_PROMPT`, when set to `0`, makes Claude Code use its full system prompt on any model. This matters for custom output styles. Claude Code has two system prompts, a full one and a shorter one, and which is used depends on the model. Only the full prompt contains the section of built-in software engineering instructions, so the frontmatter field `keep-coding-instructions`, which preserves that section, does nothing under the shorter prompt. Set the value to `0` when a style relies on that field.